Whether Claude Tag responds in a given Slack channel depends on the settings of its scopes: the organization-wide Slack page, the workspace and the channel. If a mention gets only a retirement notice, the scope is still on `Legacy`, the earlier per-user Claude in Slack; `Claude Tag version` under `Advanced` takes `New`, or `Inherit` for the parent's value. Where guests are present or the channel is shared through Slack Connect, `How should Claude work in channels with guests` matters too. The on/off control is the scope's switch: `Enable Claude Tag in Slack`, `Enable Claude Tag in this workspace` or `Enable Claude Tag in this channel`.